Posting a body to a path that is not documented can stay on the same client object a PHP application uses for its other Claude API calls. That keeps the client's authentication, retry behavior and other features in effect. You name the HTTP method and the path, then pass arrays for the query string, the headers and the body. In the Anthropic PHP SDK this is `$client->request(...)`:

```php
$response = $client->request(
    method: 'post',
    path: '/undocumented/endpoint',
    query: ['my_query_parameter' => 'value'],
    headers: ['my-header' => 'value'],
    body: ['hello' => 'world']
);
```